# How to drive a session status bar from the event stream

A status bar for Claude Managed Agents (beta) can be built entirely from session events. The steps below use a Python lookup table.

**1. Map the four status events to labels.**

```python
STATUS_LABELS = {
    "session.status_running": "Working",
    "session.status_idle": "Waiting for input",
    "session.status_rescheduled": "Retrying",
    "session.status_terminated": "Ended",
}
```

Running means that the agent is actively processing. Idle means that it finished its current task, and the event's `stop_reason` says why it stopped. Rescheduled follows a transient error, with the session retrying automatically. Terminated has two possible causes, an unrecoverable error or archiving, so "Ended" is a safer label than "Failed".

**2. Show errors beside the status.** The `session.error` event includes a typed `error` object with a `retry_status`.

**3. Animate on progress.** Use `agent.thinking` to pulse an indicator. It signals progress through extended thinking and has no thinking content to display. Replies arrive as content blocks in `agent.message`, and `agent.thread_context_compacted` notes that history was compacted to fit the context window.

**4. Replace the cost figure each time.** A `session.usage` event is a cumulative snapshot of usage and tracked list cost, with the usage totals and any budget that the session has.

**5. Merge settings changes.** After an update request changes at least one field, `session.updated` lists only the changed fields. Mark them as pending, since updates apply on the next turn.

**6. Tear down on deletion.** `session.deleted` ends any active event stream, and no further events follow it.